**Customer-owned storage (Enterprise Frontier Safeguards).** This feature stores a workspace's Sealed Safety Data in a bucket that lives in the customer's own cloud account. It belongs to Enterprise Frontier Safeguards, abbreviated EFS, which is in beta. Use of EFS falls under the agreement that the customer has with Anthropic. Examples of that agreement are the Internal use only terms, the Commercial Terms of Service, and the Service Specific Terms.